**Q: My days are wall-to-wall calls. How did Anthropic's Jared Sires use Claude to prep in the morning and wrap up at night?**

He built two skills that bookend his calendar, described in Anthropic's June 5, 2026 article. Each morning, the daily brief skill reads his calendar, runs a web search on whoever he is meeting, and produces talking points before the first call. It connects to Google Calendar and CRM data through MCP servers to pull relevant information about each customer. At the end of the day, the daily recap skill pulls from Google Docs and meeting notes to draft follow-up emails. "You couple those together and you get Claude managing your daily tasks, which essentially becomes an agent," Sires said.